Grace leads a review of a task-board widget before her company ships it in Claude. The demo works: when Claude renders a second copy, the first one disables itself. She wants to know what else to put on the release checklist.

The widget is an MCP App using instance supersession, in which copies compare a server-minted key over a `BroadcastChannel` and only the newest stays interactive. The basic election covers the common case. A production widget also accounts for four further situations:

- The scope of the channel when the resource sets a fixed `ui.domain`.
- A server key that arrives late.
- Caching the key across remounts.
- The requests that a custom `postMessage` bridge would drop.

Grace can assign each item to a developer and ask how the widget handles it before sign-off.